**Special education paperwork and MagicSchool's IEP generator**

Among the tools on MagicSchool, a Claude-powered platform for K-12 educators and students, is a generator for the Individual Education Plan, or IEP. It drafts comprehensive plans based on a teacher's observations while protecting student privacy. Adeel Khan, the career teacher who founded MagicSchool, gives an example of the safeguard: "If you accidentally include the student's name, the AI removes it in the background."

Privacy is also an area where MagicSchool has outside recognition. It earned a 93% privacy rating from Common Sense Media, a score that Anthropic's case study on MagicSchool says significantly outperforms other AI platforms. "We take this very, very seriously," Khan emphasized.

The IEP generator serves the company's broader aim, which is to use AI to save teachers time on administrative tasks and prep work so that their attention can go to student interaction. Khan links that aim to burnout, saying that "Educators experience burnout at higher rates than any other profession."

One account shows the connection in special education. A teacher approached Khan at a conference and told him that her colleague had quit, leaving her with numerous IEPs to complete in two weeks. She said that MagicSchool's IEP generator prevented her from quitting too. Khan notes that the burden falling on one educator in this way is not an uncommon story in public schools, and he says, "When we provide teachers this kind of support, it is life-changing for that teacher, but also for their students."